**The inbox-manager rule on apologizing for delays**

The inbox-manager skill in Anthropic's Small Business plugin tells Claude not to apologize for a delay in an email reply unless the business owner is genuinely late. The rule applies to every draft written under the owner's name. Its stated reason is that "Reflexive apology in every reply trains customers to expect slowness." The condition matters: an apology for lateness is ruled out only when the owner was not actually late.